**Which two files should match after the setup container regenerates an MCP tunnel's CA on Compose?**

They are `data/ca.crt`, the certificate authority (CA) that setup stored, and `data/tls.crt`, the proxy's server certificate. On a Docker Compose install of a Claude Enterprise MCP tunnel where setup created the CA, go to the deployment directory (on the first host, if you added hosts) and use OpenSSL 3 to confirm that the first signed the second:

```bash
sudo openssl verify -no-CApath -no-CAstore -CAfile data/ca.crt data/tls.crt
```

Move on with the replacement only when the command prints `OK`. If it prints anything else, don't continue, and don't have an Owner revoke anything.